The `description` field carries the task in a `user.define_outcome` event, which sets a rubric-graded goal for a Claude Managed Agents (beta) session. Its value is a string, and the agent works toward what it says. Because the task is already stated there, a separate `user.message` is normally unnecessary; the exception is a generally worded outcome such as "fixes the reported bug", which needs the report.

```python
"description": "Build a DCF model for Costco in .xlsx"
```